Ten minutes into a trial for a music-school scheduling agent, a developer is ready to send a first request and realizes he never chose a key for his own server. It started without complaint, so he suspects a missed step.

Nothing was missed. A self-hosted Claude Managed Agents server on the `memory` store, which is the default `store.backend`, can run with `server.api_key` (`CMA_SERVER__API_KEY`) unset. In that case the server creates a key itself, writes it to a file, and prints the path of that file in its log. He finds the path in the log output and reads the key from the file.

This convenience is specific to `memory`. With `store.backend: postgres`, the server API key has no default and must be provided, unless `auth.refuse_server_api_key` is `true`.